A field inspection app for iPad logs some failures from Claude that match none of the error types its developer can name in code, leaving support staff without an explanation. Claude for Foundation Models, the beta Swift package for Apple's Foundation Models framework on the OS 27 betas, maps only some Claude API errors. The rest, such as an invalid request or a permission error, arrive as a type that the package keeps non-public. A general `catch` receives them, and `localizedDescription` holds the API's error message.

```swift
do {
  let response = try await session.respond(to: prompt)
  print(response.content)
} catch ClaudeError.missingCredential {
  // Prompt for a Developer API key.
} catch let error as LanguageModelError {
  // Rate limits, timeouts, guardrails, .contextSizeExceeded, decoding.
} catch {
  print(error.localizedDescription)
}
```

The final clause covers other `ClaudeError` cases, other API errors and transport errors, so logging there gives support staff the text they lacked.